# Struct or raw JSON schema? Choosing a structured outputs route in Go

A Go program that wants Claude to answer in schema-conforming JSON (the structured outputs feature configured through `output_config.format`) has two ways to describe the shape. Which one fits depends on whether the program can rely on a beta feature.

**Pick a struct if beta is acceptable.** You declare a struct with `json` tags and give the Claude Go SDK a pointer to a variable of that type. The SDK generates a JSON schema from the struct, transforms it, and unmarshals Claude's answer into your variable. Struct schemas are in beta in Go, so the request goes through `client.Beta.Messages.New` and the `Beta` parameter types:

```go
type Shipment struct {
	Carrier string `json:"carrier"`
	Delayed bool   `json:"delayed"`
}

func main() {
	client := anthropic.NewClient()

	var shipment Shipment
	_, err := client.Beta.Messages.New(context.Background(), anthropic.BetaMessageNewParams{
		Model:     anthropic.ModelClaudeOpus5_6,
		MaxTokens: 1024,
		Messages: []anthropic.BetaMessageParam{
			anthropic.NewBetaUserMessage(anthropic.NewBetaTextBlock(
				"Extract the shipment status: Northline Freight is running two days late.",
			)),
		},
		OutputConfig: anthropic.BetaOutputConfigParam{
			Format: anthropic.BetaJSONOutputFormatParam{Schema: &shipment},
		},
	})
	if err != nil {
		panic(err)
	}

	fmt.Printf("%#v\n", shipment)
}
```

The returned message is discarded with `_` here, since the parsed values land in `shipment`.

**Pick a raw JSON schema if you need the stable method.** `client.Messages.New` is the stable call, and using it means supplying the JSON schema yourself in place of the struct.

The struct route is Go's version of a convenience found across Claude's SDKs, where a native type stands in for hand-written JSON schema and the response is parsed back into it. TypeScript does this with Zod, C# with classes or records, Java with classes, and PHP with `StructuredOutputModel` classes. The beta label concerns passing a Go struct as the schema; structured outputs as a whole is stable on the Claude API.